A contractor inherits an Android app for a language school. The ticket says only "the Zoom calls are broken," and he can't yet tell which Zoom toolkit the previous team used or what the screens react to.

That question is the first check in the Video SDK Android runbook of the partner-built Zoom plugin, found in Anthropic's `anthropics/knowledge-work-plugins` repository. The step is called "Confirm Integration Surface" and has three parts.

First, he confirms that the integration is a Video SDK custom session flow for Android and not Meeting SDK. Second, he verifies that the UI and state are driven by session events rather than meeting semantics. Third, if the app is built on a wrapper platform, where JavaScript and native code communicate over a bridge, the runbook requires JS/native bridge synchronization checks as well.

The runbook places this step ahead of its checks on credentials, lifecycle order, events and cleanup.